Inference hooks file checks, in beta for Claude Enterprise, send uploaded files for review by your AI security server, yet three outcomes add nothing to the organization's Activity Feed. The first is a file refused for its size. The second is a file refused with no verdict. The third is a file that proceeds because Anthropic can't read whether the organization may use Inference hooks. Denied files, by contrast, are recorded.